**Q: We have both a connector and a regular web product. Where can people actually use their Claude account to get in?**

In both places. Signing in with Claude, a feature of Claude Platform OAuth, starts with setting up your OAuth app for sign-in. With that done, there are two ways in: people can sign up from your connector, or they can sign in from your product.

Reaching everyone takes one more step. To make the app available to any Claude user, you publish it for review, so put that in your rollout plan. Remember too that Claude Platform OAuth is a Beta Service: it's prerelease software, it can change during the beta, and it might not be suitable for production use.